**Q: I keep my books in Zoho Books. Is there a way to use it from Claude, and what would that actually get me?**

Yes. Zoho Books is listed in the Claude marketplace at claude.com/marketplace/plugins/zohobooks, under the tagline "Accounting tasks made simple with Claude". Once you connect Zoho Books to Claude, you can get answers from your accounting data and handle everyday tasks by saying what you need in the chat. You can ask about sales, expenses and receivables, or have Claude create and update records for you. According to the listing, this spares you from searching through lists or opening each record manually in Zoho Books.